Up to 499 MB for a file sent and up to 500 MB for a file saved: these were the sizes that Claude Desktop allowed in third-party (3P) deployments as of v19.56994.1 on 2026-12-22. Approval is requested one time for each server, ahead of the first send and ahead of the first save, and scheduled tasks transfer nothing before a user has approved. All of this applies to file transfers with managed MCP servers, where an admin turned them on.